A hotel group runs three brands, each with its own email domain, and project manager Farah has planned to bring personal Claude accounts into the group's Claude Enterprise workspace one brand per week. Her timeline shows everything finished in about six weeks.

Domain claiming, available on Enterprise plans only, doesn't allow that overlap. A claim covers the domains verified when it is initiated, and only one claim can be in progress at a time. If the brands are onboarded in phases, each phase needs its own claim, and each claim has to finish its 30-day window before the next one can start. Three phases mean three windows in sequence.

When possible, Farah should have all three domains verified before an admin initiates the claim. One claim and one 30-day deadline then cover every account across the brands.